**Q: I've drafted plenty of demand letters. I assume send mode in the ip-legal cease-desist skill saves the final letter first and the review gate is an optional step I can skip afterward?**

No, the order is the reverse, and the gate is mandatory. In Anthropic's claude-for-legal ip-legal plugin, `/ip-legal:cease-desist --send` has Claude identify the right being asserted, the conduct, the relationship and the demand, calibrate to your enforcement posture, draft the cease-and-desist letter, and pass through a pre-delivery gate. The skill calls this the "loud gate." It runs before any final draft is written to disk, and the instruction to Claude is explicit: "Do not skip it."